After building a chat window where answers appear word by word, a developer at a hotel booking site reused that code for a background job that labels support tickets. Now the job collects fragments and glues them together before it can look for the label. The extra step does nothing for a classifier that parses the complete reply in one pass.

For ticket routing with the Claude API, skip streaming and take the finished message. In the Python SDK with Claude Haiku 5.5:

```python
message = client.messages.create(
    model="claude-haiku-5-5",
    max_tokens=2048,
    output_config={"effort": "low"},
    messages=[{"role": "user", "content": classification_prompt}],
    stream=False,
)
```

The prompt asks Claude to put a one-sentence summary in `<summary>` tags and the label in `<intent>` tags. The code extracts both from the full response text at once, which is the reason `stream=False` suits this job.